**README missing and README too short (Claude plugin directory)**

**README missing** and **README too short** are blocking findings from validation in the developer portal for the Claude plugin directory. They appear when the plugin folder, meaning the folder that contains `.claude-plugin/plugin.json`, lacks a README of at least 40 words. Words inside code blocks are left out of the count, and `README.md` is the preferred file name. The directory shows the README as the description of the plugin's listing.